`GET /v1/compliance/organizations/{organization_id}/settings` is the Claude Compliance API endpoint titled "Get effective organization settings". It retrieves the effective settings for an organization. The organization is given by the path parameter `{organization_id}`, which comes directly before the final `settings` segment of the URL.

```
GET /v1/compliance/organizations/{organization_id}/settings
```